**System prompt split into several blocks: mark the first or the last?**

*My Go app builds Claude's system prompt from a role description and a style guide, and it also sends tools. I want all of it in the prompt cache.*

Mark the last one. The Claude Go SDK types `System` as `[]anthropic.TextBlockParam`, so the cache marker is a field on an individual block. Setting `CacheControl` on the final system block caches the tools and the system prompt together:

```go
System: []anthropic.TextBlockParam{
    {Text: roleDescription},
    {Text: styleGuide, CacheControl: anthropic.NewCacheControlEphemeralParam()},
},
```

That constructor uses the default TTL (time to live) of 5 minutes. To confirm the cache is being hit, read `resp.Usage.CacheCreationInputTokens` and `resp.Usage.CacheReadInputTokens` on the response.